`install gh for PR status` and `gh auth login for PR status` are hints in Claude Code's footer. They appear when Claude Code has no GitHub token for checking pull request status on github.com or on a GitHub Enterprise host set as `GH_HOST`. The first shows when the `gh` CLI isn't installed, and the second shows when it is. For any other GitHub host, a missing token produces no badge and no hint.